# Design note: how Auto mode works in Claude Cowork

"Automatically approve," or Auto, is the Claude Cowork permission mode in which Claude keeps working instead of stopping at every step. A safety review takes the place of most prompts.

**The review.** Claude examines actions for hazards such as data exfiltration or prompt injection and automatically blocks anything it judges unsafe. After a block, it searches for a safer way to finish or pauses to ask you directly. If blocks keep occurring, it reverts to asking permission step by step. "Skip all approvals" has no comparable review before actions happen.

**Scope.** Auto applies to all existing connectors, plugins, the built-in browser, Claude in Chrome, and some Cowork actions like fetching websites.

**Connector permissions.** A tool set to "Needs approval" runs unprompted unless the automated check flags the action as risky. A tool set to "Always allow" bypasses both the prompt and the check, unless its connector marks it as destructive, as with a tool that deletes data. A destructive tool is still checked, or Claude asks first. "Always ask" tools, a setting that is rolling out gradually, prompt for permission, and "Blocked" tools are denied.

**Screenshots.** While Claude operates a browser or your computer, the automated check can see the latest screenshot, and Anthropic can keep a copy of it in its record of the check.

**Limits.** The check can miss risky actions, and no mode substitutes for your own judgment. For work involving money, messages sent in your name, or important files, stay close and review Claude's actions, or consider returning to "Manually approve."